`actor.email_address` and `data` are the fields to use in the Claude Enterprise Analytics API on Claude API version `2026-10-21`. In that version, the per-user usage report and the per-user cost report dropped `actor.email` in favor of `actor.email_address`. The activity summaries response dropped `summaries`, and `data` is used instead. The version is set with the `anthropic-version` request header.